**A lighter helper for simple searches**

Priya maintains a payroll service and delegates log searches to a helper agent in Claude Code. She wants that helper to skip the long reasoning that her main conversation does, so she looks for a thinking switch to put in its definition file and finds none.

The helper is a subagent, a specialized assistant that runs in its own context window. Claude Code subagents inherit the extended thinking configuration of the main conversation, and no per-subagent thinking setting exists. Whatever Priya configures for extended thinking in the main conversation is what the log searcher gets.

Two other things can be set in a subagent's definition: its model, through the `model` field (for example `model: haiku`), and its effort level, through the `effort` field. Those fields are separate from extended thinking, which always follows the main conversation.